A summer camp for young programmers wants its counselors to demo a trivia bot on the Claude API for one season. The organizer's plan is a sticky note: "delete the key in September." Last year's note was lost and the key stayed active.

Claude Platform added a built-in answer on July 8, 2026: an optional expiration for API keys and Admin API keys. It is chosen when the key is created, on the Claude Console's API keys page (platform.claude.com/settings/keys) or Admin keys page (platform.claude.com/settings/admin-keys). Three kinds of choice were offered: a preset, a custom duration, or **Never**.

A custom duration covering the camp season replaces the note. Keys that existed before the change were unaffected, so last year's key gained no end date; the organizer creates a new one with the expiration set.